**Two consequences to plan for before bringing a Cloud KMS key to Claude**

Some Claude Enterprise features behave differently or switch off when an organization uses its own Google Cloud KMS key, so an Enterprise administrator should review them first. Claude Platform has another effect to weigh: data stored earlier remains under Anthropic's key. For that reason a fresh workspace is preferred there, and whichever workspace is chosen must retain data. Both checks are prerequisites for customer-managed encryption keys (CMEK).